A vending machine operator's assistant asks for stock levels one machine at a time. The developer tried adding "use a loop" to the prompt, but never marked the tool as something code may call.

On Claude Platform that marking is the `allowed_callers` field, part of programmatic tool calling, where Claude's code calls a developer's tools from a code execution container. The value `["code_execution_20260120"]` makes a tool callable from within code execution:

```json
{
  "name": "get_machine_stock",
  "description": "Return stock levels for one vending machine",
  "input_schema": {
    "type": "object",
    "properties": { "machine_id": { "type": "string" } },
    "required": ["machine_id"]
  },
  "allowed_callers": ["code_execution_20260120"]
}
```

Leaving the field out means `["direct"]`, which guides Claude to call the tool directly. The request also needs the code execution tool at `code_execution_20260120` or later and a supported model such as `claude-opus-5-5`.

The field guides Claude but is not a hard API-level block. The client should still handle a direct `tool_use` and shouldn't treat `allowed_callers` as a security boundary.